Finance asks the team behind a podcast editing agent how much of each job's cost comes from the cheap working model and how much from the smarter model it consults. The team has been multiplying all tokens by one price.

The Claude Messages API already separates the two. With the beta advisor tool (header `advisor-tool-2026-03-01`), each advisor call is its own sub-inference and appears as an entry in `usage.iterations[]`:

```json
{
  "type": "advisor_message",
  "model": "claude-opus-5-6",
  "input_tokens": 823,
  "cache_read_input_tokens": 0,
  "cache_creation_input_tokens": 0,
  "output_tokens": 1612
}
```

The `type` field decides the price. An `advisor_message` entry is billed at the advisor model's rates, and its `model` field says which advisor that was. A `message` entry belongs to the executor, the model that carries out the task, and is billed at the executor's rates. Pricing each entry by its type gives finance the split.